# Briefing: Discovery, Canvas, and Capability Tools in Zoom for Claude

**Subject.** Zoom for Claude is a connector in the Claude marketplace for working with Zoom meetings from Claude. Its stated purpose is to let users search their meetings, recap them, and act on them. The listing names 24 tools, the individual operations that the connector offers. This briefing covers three groups of them, 15 tools in all.

**Finding meetings and their materials (seven tools).** Four tools have names tied directly to meetings or recordings: `search_meetings`, `recordings_list`, `get_meeting_assets`, and `get_recording_resource`. Three more carry broader names: `search`, `search_describe_capabilities`, and `ask`. Note that `search` and `search_meetings` are two separate tools.

**Canvas collaborators (four tools).** Every tool that begins with `canvas_` concerns the collaborators on a file. They are `canvas_add_file_collaborators`, `canvas_list_file_collaborators`, `canvas_modify_file_collaborator_role`, and `canvas_remove_file_collaborator`. The add and list tools use the plural "collaborators", while the modify and remove tools use the singular "collaborator".

**Capabilities (four tools).** The tools that begin with `capabilities_` are `capabilities_discover`, `capabilities_describe`, `capabilities_invoke_read`, and `capabilities_invoke_write`. Invocation appears as two tools, one named for reading and one named for writing.

**A naming trap.** `search_describe_capabilities` and `capabilities_describe` share two words, but Zoom for Claude lists them as distinct tools. The first starts with `search_`, and the second belongs to the `capabilities_` group.